**How does webpage content actually get to Claude when it browses, and which parts of it can I trust?**

It has one route: with the browser use tool (`browser_toolset_20260801`), page content reaches the Claude API only as the tool results your executor code returns. You decide what goes in them, and none of what a page supplies should be trusted. That covers the obvious text, and it also covers the metadata you report in a `browser_state` block: tab titles, tab URLs, and each download's `url`, `path`, and `error`.

Build page reads from what the page renders, meaning the accessibility tree or the visible text. Raw DOM source is the wrong input, because it would carry hidden text through to Claude.